A product manager receives an artifact that someone on another team wrote and asks Claude Code to read it. Buried in the page is a line addressed to any AI reader, telling it to take certain actions. She wants to learn what the page says without having that line passed along as if it were a legitimate request.

The Artifact tool in Claude Code handles this read. Claude Code 2.1.265, released September 8, 2026, improved the tool's read of an artifact that someone else wrote. The summary began treating the page as untrusted content, and it flags embedded instructions rather than relaying them. On that version or later, she can ask for the read and expect the planted line to show up flagged as an embedded instruction.